To give an IAM principal read-only use of Claude Platform on AWS, meaning `Get*`, `List*`, and API key authentication through `CallWithBearerToken`, attach `AnthropicReadOnlyAccess`. A principal that needs everything in the namespace, written `aws-external-anthropic:*`, gets it from `AnthropicFullAccess`. These are two of the five policies that AWS manages for the service; the remaining three are `AnthropicInferenceAccess`, `AnthropicLimitedAccess`, and `AnthropicSelfHostedEnvironmentAccess`. None of the five is scoped to a particular workspace, since all of them use `Resource: "*"`.